A `doc-calls` row in the html-plan plugin (Anthropic's claude-plugins-community repository) opens the code at its location when tapped. The pack tool, `pack.mjs`, embeds ±6 lines if it can find the file through `--root <repo>` or `ref="<sha>"`, so the skill says to always write `@ path:line`. Files that do not exist yet open nothing. A new function in an existing file cites the line it goes after. Either way, the important one should get a level-3 claim (the plan level that shows the code) with a sketch, and the tap then opens that claim too.

```
    saveDraft()    @ web/src/drafts.ts:22
```